CMEK, short for customer-managed encryption keys, adds an organization's own key as a second layer above the encryption Anthropic applies to stored data. The data itself is encrypted and decrypted by Anthropic's data keys. The organization's key operates one level up, where it encrypts those data keys, an operation called wrapping. It is never the key applied directly to the stored content. This two-layer arrangement is known as envelope encryption.